A new solo general counsel has just installed a plugin for corporate legal work and goes straight to the command for editing settings, hoping to record who should receive escalations. She has not been through any setup.

The command she typed, `/corporate-legal:customize` from the corporate-legal plugin in Anthropic's claude-for-legal repository, only adjusts a practice profile that already exists. The skill has Claude check the plugin config first. When that file is missing, or when it still holds `[PLACEHOLDER]` values, Claude is told to say:

> You haven't run setup yet. Run `/corporate-legal:cold-start-interview` first — customize is for adjusting a profile you already have.

Her next step is therefore the cold-start interview, which walks through module selection and writes the profile. Once it exists without placeholders, customize can change individual items.